For questions about supplier contracts, performance and risk, or for evaluating and comparing vendors, Anthropic's Operations plugin has the `vendor-management` skill. Finding bottlenecks, cutting waste and streamlining workflows fall to `process-optimization`. Planning and carrying out an organizational or technical change, with its communication, training and adoption, is the subject of `change-management`. Claude draws on these skills automatically when they are relevant, and they ship with the Operations plugin in anthropics/knowledge-work-plugins.